**Comparing the two tool groups of the Fitch Solutions plugin for Claude**

The Claude marketplace listing for the Fitch Solutions plugin shows 18 tools, and their names divide them into two groups by prefix. The "rdr-" group has eight members and the "cs-" group has ten.

| "rdr-" tools (8) | "cs-" tools (10) |
|---|---|
| rdr-ask-research | cs-get-article-headlines |
| rdr-get-financial | cs-get-articles-content |
| rdr-get-krd | cs-get-business-profile |
| rdr-get-peers | cs-get-companies |
| rdr-get-ratings | cs-get-core-scores |
| rdr-get-entities | cs-get-credit-views |
| rdr-get-issues | cs-get-cs-views |
| rdr-get-research-list | cs-get-deals-and-tranches |
| | cs-get-event-risk |
| | cs-get-key-metrics |

The groups differ in the verb that follows the prefix. All ten "cs-" names continue with "get". Seven of the eight "rdr-" names do the same, and rdr-ask-research is the only tool of the 18 that uses "ask".

They also differ in vocabulary. The word "research" occurs only on the "rdr-" side, in rdr-ask-research and rdr-get-research-list. Words for articles and views occur only on the "cs-" side, in two names each.

On the listing itself, the tools are not sorted strictly by prefix. Five "rdr-" tools come first, the ten "cs-" tools follow, and rdr-get-entities, rdr-get-issues and rdr-get-research-list close the list.